**Q: I want to track how slow each tool is. Do I need to run my own timer across hooks in the Python Agent SDK?**

Check `duration_ms` first. In `claude-agent-sdk`, two hook input types include it: `PostToolUseHookInput`, for the `PostToolUse` event called after a tool call succeeds, and `PostToolUseFailureHookInput`, for the `PostToolUseFailure` event called when a tool execution fails. In both, `duration_ms` is an `int` giving the tool execution time in milliseconds, so the same timing code covers successes and failures.

The field is optional on both types, so allow for it to be missing:

```python
def timing(hook_input):
    ms = hook_input.get("duration_ms")
    if ms is None:
        return None
    return hook_input["tool_name"], ms / 1000  # seconds
```

`PreToolUseHookInput`, which describes a tool before it runs, has no such field.